**A one-second pause and a fixed price**

In Anthropic's sample Claude insurance chatbot, the pricing step runs `time.sleep(1)` and then hands back 100, a monthly premium in USD. This is placeholder behavior, and an HTTP endpoint or a database lookup can take its place. The placeholder accepts `make`, `model`, `year`, `mileage` and `driver_age`, the same five names that the tool's `input_schema` declares, so Claude's arguments need no renaming on the way in:

```python
func_params = tool_use.input
premium = get_quote(**func_params)
```

Here `tool_use` is Claude's tool request block, and the Python stub being called is `get_quote(make, model, year, mileage, driver_age)`.